**Getting one person's local sessions**

*For remote sessions I pass `user_ids[]` and get just that person's results. What's the matching parameter on the Compliance API's local session list?*

There is none. The two session lists differ in what they can filter:

| List | Organization filter | User filter |
| --- | --- | --- |
| Remote session list | `organization_ids[]` | `user_ids[]` |
| Local session list | none | none |

To attribute local sessions to a person, fetch the list and read `user.id` on each session object. Keep the sessions whose `user.id` equals the `user_...` identifier you are after, which you can get from List organization users. The narrowing happens in your own code for local sessions and in the request for remote ones.